A weather-app company already runs its own telemetry collector, and a developer there is weighing whether it can double as the archive of what engineers discussed with Claude Code and Cowork.

Two mechanisms overlap here and serve different needs. OpenTelemetry (OTEL) logging streams per-event telemetry to infrastructure the company operates, as activity occurs, which fits the collector. The Compliance API's session endpoints retrieve retained per-session Claude Enterprise transcripts from Anthropic after the fact, which fits the archive.

OTEL can capture prompts and responses as well, but Anthropic recommends the Compliance API for retrieving the content of Cowork and Claude Code sessions. Running both is practical: OTEL events and Compliance API records share organization and user identifiers, so the developer can join the live stream to the transcripts on those values.